Priya runs infrastructure for a freight company, and a colleague has asked her which rule lets Claude reach a carrier's tracking host. She has the rule's identifier and wants to inspect it before she decides whether to edit or remove it.

In the beta Claude Tag organization API, that rule is a Bundle Domain, an entry by which a Bundle allows or blocks requests to hosts. A Bundle is a set of things granted to Claude, such as Plugins, repositories, credentials and domains. Each Bundle Domain has one address, and the HTTP method picks the operation:

```
GET    /v1/organizations/claude_tag/bundles/{bundle_id}/domains/{domain_id}
POST   /v1/organizations/claude_tag/bundles/{bundle_id}/domains/{domain_id}
DELETE /v1/organizations/claude_tag/bundles/{bundle_id}/domains/{domain_id}
```

GET is Get Bundle Domain and returns the entry. POST is Update Bundle Domain and changes it. DELETE is Delete Bundle Domain and removes it. Priya starts with GET, filling in both the Bundle's identifier and the entry's.